**Q: What warranties do I give on code contributed under the claude-tag-plugins CLA?**

By default, none. Section 6 of the Individual Contributor License Agreement (CLA) v2.2 for Anthropic's claude-tag-plugins GitHub project says you provide your Contributions, meaning the original work you intentionally submit to Anthropic, PBC, on an "AS IS" basis, without warranties or conditions of any kind, either express or implied. It lists title, non-infringement, merchantability and fitness for a particular purpose, and because that list is given "without limitation", the disclaimer reaches beyond those four. There are two exceptions: the disclaimer holds unless applicable law requires otherwise or something different has been agreed to in writing.